**I pass `/<skill-name>` as my `claude -p` prompt, and the skill runs in a subagent. Nothing streams until it's done, and `parent_tool_use_id` doesn't match any tool call. What's going on?**

Both effects are normal in Claude Code. A forked skill, one that runs in a subagent, has no tool call behind it when you start it by passing `/<skill-name>` as the prompt. With no tool call ID to use, its `stream-json` messages carry a `parent_tool_use_id` value that starts with `forked-command-`. They arrive together and in order after the skill finishes, not while it works.

Match on the `forked-command-` prefix rather than the whole string, because the name after the prefix can differ from the one you typed. These messages require Claude Code v2.1.287 or later.